`%pip install` is the notebook command that opens Step 1 of the Claude Cookbook tutorial "How to build a RAG system using Claude and MongoDB" (March 6, 2024). One line installs five Python packages:

```python
%pip install pymongo datasets pandas anthropic voyageai
```

The package `pymongo` talks to MongoDB, `datasets` comes from Hugging Face, `pandas` handles data manipulation, `anthropic` gives access to Claude models, and `voyageai` gives access to VoyageAI's embedding models.